**What do PgUp and Home select on a destructive prompt in Claude Code? And which option does a `/feedback` draft start on?**

From Claude Code 2.1.332, pressing PgUp or Home on a destructive question goes to No. One example of such a question is running `/clear` from an agent's view.

The same release changed `/feedback` drafts in the terminal so that they open on "Not now". That option sits above two separate rows: one sends the report alone, and the other sends the report with the transcript. Sending either version means moving off "Not now" and choosing one of those rows.